**Which model costs $10/$50 per Mtok with $0.25/Mtok cache reads?**

A 1M context, a price of $10/$50 per million tokens (Mtok) and cache reads at $0.25/Mtok are the figures that the Claude Code changelog lists for Claude Fable 5.1. Other models have their own cache-read prices. Version 2.1.257 of Claude Code introduced this model and made it the default among the Fable models at that release. Its identifier is:

```
claude-fable-5-1
```